An events agency is preparing an international webinar that will be broadcast online, take audience questions, and offer spoken translation, signing and on-screen text. Rafael, its developer, needs five entry points. The Zoom plugin's guide to the Zoom Windows Meeting SDK lists all five as Windows-only features, each one getter away from `IMeetingService`.

Live streaming comes from `GetMeetingLiveStreamController()`. Webinar Q&A comes from `GetMeetingQAController()`. Language interpretation is reached with `GetMeetingInterpretationController()`, and sign language has its own getter, `GetMeetingSignInterpretationController()`. Closed captions come from `GetMeetingClosedCaptionController()`, which returns an `IClosedCaptionController`.

Because these controllers exist on Windows only, a cross-platform app should wrap access to them in `#if defined(WIN32)` guards.